Block boundaries within a `search_result`'s `content` array decide how narrow a citation from the Claude Messages API can be. Models that support search results, such as `claude-opus-5-6`, cite whole text blocks and never a substring of one. A result split into short blocks, each on one topic, yields citations whose `cited_text` covers only the relevant passage. A result packed into one long block yields the full text in `cited_text` every time it is cited.